A corporate trainer likes to split a workshop into small discussion groups, bring everyone back afterward, and appear in front of a company-branded image instead of her home office. The engineer maintaining the training portal needs to wire these actions into the embedded meeting.

The portal uses Client View, the full-page mode of the Zoom Meeting SDK for Web. In the zoom-meeting-sdk-web skill from the Zoom plugin in Anthropic's knowledge-work-plugins repository, breakout rooms take three calls: create them with a `rooms` array, open them, then close them. The background image is set with `ZoomMtg.setVirtualBackground` and an `imageUrl`. The skill's troubleshooting table adds that a virtual background requires SharedArrayBuffer and Chrome or Edge.

```javascript
// Breakout rooms
ZoomMtg.createBreakoutRoom({ rooms: [...] });
ZoomMtg.openBreakoutRooms({});
ZoomMtg.closeBreakoutRooms({});

// Virtual background
ZoomMtg.setVirtualBackground({ imageUrl: '...' });
```